Nadia leads customer support at a software company and was told that she can now see analytics on how the organization uses Claude. She searched through organization settings, found no such page, and was about to ask IT to redo her permissions.

She is looking in the wrong place. On Claude Enterprise, members who are granted Analytics access through a custom role view analytics in Settings > Analytics, not in organization settings. Nadia should open Settings and go to Analytics.

If it still doesn't show up, two checks help. Role changes may take up to 15 minutes to take effect, and a browser refresh may be needed. An administrator can also open the "⋮" menu on her row in Organization settings > Members and select "View effective role" to confirm that one of her roles provides the permission.